Claude Opus 5.5, used in Claude Code, is the model with which J.Crew's product team built a working prototype of Style Advisor, the company's AI stylist. J.Crew's engineers then took that prototype to production. Style Advisor launched on JCrew.com on November 12, 2026, helping customers shop by complete outfit.